Records describing your end customers on the Claude API last until you delete them, kept under standard policy and outside zero data retention (ZDR). They hold metadata only, with no prompts and no Claude outputs. An organization with HIPAA readiness may create them but must leave protected health information (PHI) out, as the service is not HIPAA eligible. These records are user profiles, managed through the `/v1/user_profiles` endpoint.